An internal auditor reads a draft investigation that says only that the data was aligned. She cannot tell whether the clocks agree to seconds or to half an hour, so she cannot judge the conclusions. The `root-cause-capa` skill in Anthropic's Claude for Manufacturing plugin addresses this in the last of its four verification steps, which tells Claude to state the residual uncertainty, meaning the timing error that remains after the timelines have been reconciled.

The skill's time-alignment reference gives the standard directly: "Aligned to within about two minutes" is a useful statement, and "Aligned" on its own is not. The size of the error matters because, as the reference's own example explains, an error larger than the window being reasoned inside makes a correlation unsafe. The alignment result is reported in the evidence appendix.